**We run Claude on Google Cloud and want to toggle tools between turns. Does it matter whether our setup is Anthropic managed or Google managed?**

It decides which beta header you can use. Mid-conversation tool changes are in beta, and the two headers that enable them cover different platforms.

`inline-tools-2026-09-15` is supported on the Claude API, Claude Platform on AWS, Claude Models on Google Cloud (Anthropic managed) and Microsoft Foundry.

`mid-conversation-tool-changes-2026-07-01` is supported on those four plus Amazon Bedrock and Claude Models on Google Cloud (Google managed).

On Google managed, send `mid-conversation-tool-changes-2026-07-01`. Anthropic managed accepts both, and in that case you should send `inline-tools-2026-09-15`. Either way, the model must be one that supports mid-conversation system messages, such as `claude-opus-5-6`.